Authenticating to `auth.claude.com` without a client assertion, the JWT that an identity provider issues and signs, is possible in the Claude Platform OAuth beta when the app is a confidential client. Such an app drops both `client_assertion_type` and `client_assertion` from the request body and sends its client secret there instead. The parameter that carries the secret is `client_secret`.